**After taking a secret out of a conversation**

Cutting a secret, personal data, or injected text from earlier messages changes what came before Claude's thinking blocks. On a preserved-thinking model like `claude-opus-5-5`, the Claude API can then answer with the 400 error saying a block is bound to a different conversation. The right repair is manual: remove the invalid thinking blocks from your history. The error message offers a beta setting as an alternative, but that setting would leave the thinking sitting in the history you store, so skip `prefix_mismatch_behavior: "drop_block"` here.